An engineer building a personal desktop assistant gave Claude mouse and keyboard control, then wondered whether the request should offer anything more for jobs involving files and shell commands. Claude typically uses two other tools alongside computer use, the Claude Platform tool for screenshots, clicks and typing: the text editor tool and the bash tool. All three go in the same `tools` array of a Messages API request. This Python call declares them for Claude Opus 5.6:

```python
client = anthropic.Anthropic()

response = client.messages.create(
    model="claude-opus-5-6",
    max_tokens=1024,
    tools=[
        {"type": "computer_toolset_20260801"},
        {"type": "text_editor_20250728", "name": "str_replace_based_edit_tool"},
        {"type": "bash_20250124", "name": "bash"},
    ],
    messages=[{"role": "user", "content": "Save a picture of a cat to my desktop."}],
)
```

Here the computer toolset entry has only a `type`, while the editor and bash entries each have a `name` as well. The request needs no beta header.